**A "kept" message in the terminal left running overnight**

Priya, a site reliability engineer, runs `claude remote-control` in `worktree` mode, with a `WorktreeCreate` hook preparing each session's directory. After a session ends, the terminal running the command prints:

```
worktree removal failed, kept: <path>
```

Claude Code shows this line when `claude remote-control` tried to clean up a hook-created worktree and the directory stayed on disk. There are two causes to check. The first is that no `WorktreeRemove` hook, the cleanup partner of `WorktreeCreate`, is configured; on this route Claude Code keeps the worktree and doesn't fall back to git. The second is that the `WorktreeRemove` hook ran, exited non-zero, and the directory at `worktree_path` still existed afterward.

Priya finds she never added the hook. She writes one that checks for uncommitted work and mounted disks before deleting, and expects it to run without a prompt.